**`${CLAUDE_SKILL_DIR}` in `SKILL.md`**

`${CLAUDE_SKILL_DIR}` is what a custom skill's `SKILL.md` should use when it refers to a script in the skill's `scripts/` folder. Starting the path with it makes the path resolve wherever the skill is installed. In a brand-guidelines skill for Claude that bundles a Python contrast checker at `scripts/check_contrast.py`, the instructions give the command as:

```text
python3 ${CLAUDE_SKILL_DIR}/scripts/check_contrast.py
```